**The claude-for-legal templates are "cookbooks, not products"**

The Claude Managed Agent templates in Anthropic's anthropics/claude-for-legal repository are described there as "cookbooks, not products." Each is a starting point. A team has to adapt it to its document management system, contract repository, Slack workspace, notification routing and review cadence. The repository says plainly that the templates will not work out of the box without that adaptation, and that they are not supposed to.